`403` on the Admin API `desktop_config` endpoint has two causes. Either the key lacks the scope that the request needs, or it isn't an organization-level key. A scope is a permission selected when the key is created: `read:desktop_config` allows reading the Claude Desktop Enterprise Admin Console configuration, and `write:desktop_config` allows replacing it. The Primary Owner selects scopes under **Organization settings > API**. If those scopes don't appear there, check that you are in the Claude Desktop deployment's organization.